**An unfamiliar suffix after the name**

Ingrid reviews internal tooling at a design firm. A colleague sent her a Claude Code debug log from testing a mod called `first-mod`, and the log calls it `first-mod@inline`. She wonders whether someone renamed the mod or whether a different one was loaded by mistake.

It is the same mod. In the Claude Code debug log, a mod loaded with the `--plugin-dir` flag appears under its name followed by `@inline`. Her colleague had started the session against a working copy:

```bash
claude --debug-file ./mod-debug.log --plugin-dir ./first-mod
```

The load line in that log therefore reads:

```text
hooks module first-mod@inline loaded (worker, environment 2, tier user); events: session.start,tool.call,command.run,ui.render
```

Filtering the log with `grep first-mod` still matches the line, because the mod's name comes first and `@inline` follows it.